# Design note: guarding and observing tool calls in Claude Code

This note describes a set of Claude Code hooks, handlers that run on lifecycle events, for a team that wants to refuse certain commands and keep track of changes to its repository.

**Guarding.** A `PermissionRequest` hook runs when Claude Code is about to ask for permission. It returns a `decision` whose `behavior` is `"allow"` to grant or `"deny"` to refuse. For refusals, the design uses the two deny-only fields: `message` explains the refusal to Claude, and `interrupt: true` stops Claude.

```json
{
  "hookSpecificOutput": {
    "hookEventName": "PermissionRequest",
    "decision": {
      "behavior": "deny",
      "message": "Deleting node_modules is not permitted here.",
      "interrupt": true
    }
  }
}
```

The team's deny rules stay in force, since a hook's approval cannot grant what a deny rule refuses. The exception is a mod, a plugin that registers JavaScript function hooks, when it overrides the rule.

**Observing.** A `PostToolUse` hook runs right after a tool finishes successfully and matches on tool name, as `PreToolUse` does. The design sets the matcher to `"*"` (omitting it works equally) so that every successful tool triggers the hook, which runs `git status --porcelain` to see what changed. The same script is added under `PostToolUseFailure` for calls that fail. If the team later moves the script into managed settings, it must accept failures under `PostToolUse` too, because hooks from managed settings also run after some failed calls in the main conversation.

**Watching one file.** An `Edit|Write` matcher was rejected for the main configuration file, because it misses rewrites by a `Bash` command or an outside process. A `FileChanged` hook catches the change whatever wrote it.